**What comes after the warmup**

Once you have rebuilt the company-briefing agent in the `00-warmup` breakout of Anthropic's agent-sdk-workshop repository, the next step is to leave that familiar domain and choose another breakout. As in the warmup, breakouts have you pick tool categories, pick sub-agents and edit the system prompt. There are five to choose from:

- `account-intelligence`
- `chief-of-staff`
- `customer-support`
- `freeform`
- `sre-agent`